**Replacing a copy-and-paste workaround in a study tool**

Mei maintains a flashcard MCP App that renders in Claude. Its current workaround displays a sentence and tells students to copy it into the chat. She would like the app to pass the request along itself.

The call for this is `app.sendMessage`, made in the script of the view, which is one rendered instance of the app's UI in Claude. It takes two fields. Set `role` to `"user"`, and put the message in `content` as `text` blocks. Here `app` is a connected `App` from the TypeScript package `@modelcontextprotocol/ext-apps`, and the call sits in a click handler:

```ts
const { isError } = await app.sendMessage({
  role: "user",
  content: [
    { type: "text", text: "Quiz me on these Spanish verbs: ser, estar, tener." }
  ]
});
```

Claude receives the call as a `ui/message` request. It acts on the message only when the student agrees, unless the student has already agreed to the app's messages.